A project accountant insists he never saw a permission request before Claude for Excel acted on his sheet. The platform engineer has found the turn's prompt in the company's custom OpenTelemetry collector and now needs the actions behind it.

In Claude for M365 telemetry, on Claude Enterprise or a direct-provider deployment, she takes the trace ID of the turn's root `agent.query` span and follows it to the `agent.tool_execution` descendants, ordered by timestamp. Three attributes matter:

- `tool.input` shows what was attempted.
- `tool.output` shows the result.
- `tool.accept_decision` shows whether the add-in required the user's approval before the tool started.

That last attribute describes the moment before the tool starts. Some tools ask during the run instead, including ones recorded as `auto_accept`, such as `update_setting`. Only tool calls that have `agent.tool_execution` spans appear in this walk.